Self-chat, in the iMessage channel plugin for Claude Code, means opening Messages on any device signed into your Apple ID and texting yourself. Those messages bypass the plugin's access gate, the filter on incoming texts, and need no setup. Other senders fall under the default policy, `allowlist`, which lets nothing through until the sender's handle (a phone number or Apple ID email) has been added:

```
/imessage:access allow <address>
```